Two engineers at a print-shop software company are splitting up a project in which Claude operates a layout program. One has written functions that move the pointer and capture the screen. The other asks who calls them, and who talks to the API.

An environment for Claude's computer use tool (`computer_toolset_20260801`) separates these jobs into two components. The tool implementations are integration code that translates Claude's abstract requests, such as "move mouse" or "take screenshot", into actual operations in the virtual environment. The first engineer's functions belong here, selected by each `tool_use` block's `name` together with its `toolset_name`.

The agent loop is the program that handles communication between Claude and the environment. It sends Claude's actions to the environment and returns the results, such as screenshots and command outputs, to Claude. The second engineer owns that part, replying with one `tool_result` for each `tool_use` block.